# How to unpause a Managed Agents deployment with curl

The Claude API has a beta endpoint, Unpause Deployment, for unpausing a Managed Agents deployment. Its method and path are `POST /v1/deployments/{deployment_id}/unpause`.

**1. Identify the deployment.** The endpoint's only path parameter is `deployment_id`, a string that uniquely identifies the deployment to unpause. An example of a deployment ID is `depl_011CZkZcDH3vPqd7xnEfwTai`. Store yours in the shell variable `DEPLOYMENT_ID`, and your API key in `ANTHROPIC_API_KEY`.

**2. Choose the headers.** Three headers are optional on this endpoint: `anthropic-version` takes a string, `anthropic-beta` takes an array of AnthropicBeta values, and `anthropic-workspace-id` takes a string. The request below sends the first two, with the values `2026-10-21` and `managed-agents-2026-04-01`.

**3. Send the POST.** The request carries no body, and it declares that with `Content-Length: 0`.

```bash
curl https://api.anthropic.com/v1/deployments/$DEPLOYMENT_ID/unpause \
    -X POST \
    -H 'Content-Length: 0' \
    -H 'anthropic-version: 2026-10-21' \
    -H 'anthropic-beta: managed-agents-2026-04-01' \
    -H "Authorization: Bearer $ANTHROPIC_API_KEY"
```

The last header uses double quotes so that the shell expands the key variable.

**4. Read the response.** Unpause Deployment returns the deployment itself as a `BetaManagedAgentsDeployment` object. In the example 200 response for a deployment named "Daily order report", three fields describe the object and its state (other fields omitted):

```json
{
  "paused_reason": null,
  "status": "active",
  "type": "deployment"
}
```

The `type` value identifies the object as a deployment, `status` reads `"active"`, and `paused_reason` is null.